"Join fails quickly" and "Intermittent load issues" are two branches of the decision tree in the Meeting SDK 5-Minute Preflight Runbook, which belongs to the partner-built Zoom plugin in Anthropic's knowledge-work-plugins repository. The runbook attributes a Zoom Meeting SDK join that fails quickly to a signature payload mismatch or an expired signature. It attributes intermittent load issues to cross-origin isolation or to interference from a browser extension.